# `find` and `get_page_text` Compared

The Claude Messages API's browser toolset has two actions that gather information from a web page in different forms. `find` locates particular elements from a description, whereas `get_page_text` returns what the page visibly says.

| | `find` | `get_page_text` |
|---|---|---|
| Tool use block | `BrowserFindToolUseBlock` | `BrowserGetPageTextToolUseBlock` |
| Input type | `BrowserFindInput` | `BrowserGetPageTextInput` |
| Required input field | `query` (string) | none |
| Optional input field | `tab_id` (string or null) | `tab_id` (string or null) |
| Config overrides | `BrowserFindConfig` | `BrowserGetPageTextConfig` |

Their inputs differ most. `BrowserFindInput` cannot go without `query`, a natural-language description of the element or elements to find. `BrowserGetPageTextInput` has only the optional `tab_id`. The `get_page_text` action delivers the visible text content as plain text with priority given to article content, and it is suited to text-heavy pages such as articles and documentation.

The tool use blocks, which are the objects that represent a call to each action, have matching structures. Both contain `type` (defaulting to `"tool_use"`), `id`, `caller`, `input`, `name` and `toolset_name: "browser"`. In one block `name` is `"find"`, and in the other it is `"get_page_text"`. `BrowserFileUploadToolUseBlock` for `file_upload` and `BrowserFormInputToolUseBlock` for `form_input` carry these six fields as well.

Config overrides are defined action by action. Alongside the two config objects in the table, the Messages API defines `BrowserFormInputConfig` for `form_input` and `BrowserHoldKeyConfig` for `hold_key`.